**I maintain one internal tool for two Claude organizations, one Console and one Enterprise. Can a single "remove admin" button work for both via the Admin API?**

No, because the outcome depends on the organization type.

In the Claude Console organization, the Admin API can remove an admin when you send the right credential. One exception applies: in a few organizations the request returns a 400 error with any credential.

In the Claude Enterprise (claude.ai) organization, the Admin API can't remove admins at all, so your button should point people to https://claude.ai/admin-settings instead.

For the Console path, check that the request succeeded, since a failed removal leaves the person's access in place.